**How to prepare for a Claude monitoring loop**

In Stage 6: Maintain of the AI-native SDLC playbook from Claude Academy, a script watches a metric and invokes Claude when readings breach a control band, the range around the metric's normal level. Work through this list before building one.

**1. Confirm the prerequisites.** Four practices come first:
- intent.md, the structured output that lets the loop restart the lifecycle
- Claude-accelerated PR reviews
- hooks that serve as an action boundary
- a rollback path for CI/CD, which the highest autonomy tier invokes

**2. Gather the infrastructure.** The detection script needs a metrics store that it can query, such as Prometheus, the CI system's API or an equivalent. The loop also needs read access to the repository. Finally, it needs a way to run Claude Code non-interactively in CI, or the Agent SDK for a service that receives webhooks.

**3. Pick one metric.** The service owner or platform engineer chooses a single metric with a stable rolling baseline. CI test failure rate, post-deploy 5xx rate and PR cycle time are all examples.

**4. Choose the trigger layer.** A scheduled workflow in GitHub or GitLab works, and so does a webhook from the existing monitoring stack or a cron job inside the network.

**5. Keep the run stateless.** Claude runs either as a non-interactive step on a CI runner or as an Agent SDK service in a sandboxed container. Because the run is stateless and non-interactive, a loop can begin and end without anyone starting it.

As an example, a team tracking CI test failure rate could query its CI system's API from a scheduled GitHub workflow and run Claude Code as a non-interactive step on the runner.